An event-planning company runs an agent that works through venue options over many steps in one session. Its developer, worried that the accumulated context is reprocessed at full price on every step, begins drafting a ticket to add some reuse mechanism.

The agent runs on Managed Agents, so the ticket is unnecessary. Prompt caching, which lets the API resume from a repeated prompt prefix, is always on in Managed Agents. This differs from the Messages API, where a request opts in with `cache_control`.

Cache entries in Managed Agents use a 5-minute lifetime by default. To see the effect, the developer reads the session's usage, where cache reads and cache writes both show up. Prompt caching on Managed Agents has Beta status for all models on the Claude API, Claude Platform on AWS, and Claude Models on Google Cloud (Anthropic managed).